A corporate secretary needs to track a board resolution for closing and doubts that a format designed around counterparty approvals has room for it. The handoff schema in the closing-checklist skill, from the corporate-legal plugin in Anthropic's claude-for-legal repository, is the format upstream skills use to pass along findings, and it is meant to cover the full range of pre-closing actions, not just consents. Beyond its required fields it has three groups. Consent and third-party action fields are `counterparty`, `guarantor`, `conditions` and `notice_deadline`. Corporate action fields are `approval_body` (Shareholders, Board, Committee or Regulator), `approval_threshold` and `statutory_or_charter_source`. Timing fields are `estimated_time_to_complete` and `must_occur_before`, whose examples are closing, signing or the end of a hiatus period. The secretary's resolution fits the corporate action group, with Board as the approval body.